**Concert seats that were never reserved**

Fans ask a ticketing assistant to hold seats. After long answers, the logs show `stop_reason` equal to `tool_use`, yet the handler finds nothing to run in that response and the seats stay free.

The handler reads only the last response, which isn't enough under Resumable Messages. In this Claude API beta (header `resumption-2026-10-08`), one turn can span several responses, pausing and continuing from a token. Claude may have written its calls to the app's client tools before a pause, so the response that finally stops with `tool_use` might contain no `tool_use` block at all. The fix is to collect the complete `tool_use` blocks from every response of the turn, leave out skipped calls, and run the rest when `tool_use` arrives as the stop reason.